Luis extracts line items from supplier invoices with Claude and Python. His prompt begs for clean JSON, and a pile of regular expressions repairs whatever comes back. He finds two code samples online that set the reply's format, and they use different parameter names.

The feature that fits is Structured Outputs, and the two names come from different releases of the Anthropic Python SDK. Version 0.73.0 (2025-11-14) added structured outputs as a beta. Version 0.77.0 (2026-01-29) added support for Structured Outputs in the Messages API and migrated to sending the message format in `output_config` rather than `output_format`. Luis should install at least 0.77.0 and follow the sample that uses `output_config`; the one with `output_format` reflects the shape used before that migration.